**Four misreadings of Claude Managed Agents telemetry, corrected**

Dashboards built on Managed Agents events sometimes draw the wrong conclusion from a correct number. Four cases follow.

**"A web fetch count of zero proves the agent never fetched a page."** It proves nothing of the kind. The `session.usage` event, which reports a session's cumulative usage, has a `server_tool_use` block with two counts: `web_search_requests` and `web_fetch_requests`. The second is informational only. Web fetch is not metered, so it currently reads 0 regardless of what the agent did.

**"Running three threads in parallel triples the session's `active_seconds`."** Time during which concurrent threads overlap is counted a single time in the session's `active_seconds`. This matters for spend, since runtime cost is priced on that value.

**"If the dashboard was disconnected when `session.usage` was emitted, the totals are gone."** They remain available in two places. The event is part of the session's events list, and the session object exposes the same totals in its `usage` field.

**"The agent always has its whole conversation verbatim in context."** When the history no longer fits, it is summarized, and the session emits `agent.thread_context_compacted` to say so. The event includes `pre_compaction_tokens`, which lets a dashboard show how much was squeezed into the summary. A timeline that ignores this event type hides the moment at which the conversation history was condensed.